# Phone Sites in the Zoom Phone API

The partner-built Zoom plugin in the GitHub repository anthropics/knowledge-work-plugins includes `skills/rest-api/references/phone.md`, an endpoint inventory that mirrors the official Zoom API Hub OpenAPI document for Zoom Phone. Endpoints in it are grouped by tag, and each has an operation ID, the name that identifies it. The Sites tag holds 12 operations, which fall into three groups. All paths are relative to the base URL `https://api.zoom.us/v2`.

## The site itself

Five operations act on sites directly. On the collection path `/phone/sites`, `GET` lists phone sites (`listPhoneSites`) and `POST` creates one (`createPhoneSite`). On `/phone/sites/{siteId}`, `GET` returns the site's details (`getASite`), `PATCH` updates them (`updateSiteDetails`), and `DELETE` deletes the site (`deletePhoneSite`).

## Individual settings

Four operations share the path `/phone/sites/{siteId}/settings/{settingType}`, where `{settingType}` selects the setting. A setting is read with `GET` (`getSiteSettingForType`), added with `POST` (`addSiteSetting`), changed with `PATCH` (`updateSiteSetting`) and removed with `DELETE` (`deleteSiteSetting`).

## Customized outbound caller ID numbers

The remaining three operations manage the phone numbers a site uses for its customized outbound caller ID. They all live at `/phone/sites/{siteId}/outbound_caller_id/customized_numbers`. `GET` lists the numbers (`listSiteCustomizeOutboundCallerNumbers`), `POST` adds numbers (`addSiteOutboundCallerNumbers`), and `DELETE` removes them (`deleteSiteOutboundCallerNumbers`). The inventory shows no `PATCH` on this path.

Scope names are defined per operation, so the plugin's reference advises checking the API Hub operation page for the exact scopes before implementation.